"You cancelled the login," says the message on a coworking-space booking site, and a visitor writes in to say they cancelled nothing. The site shows that text whenever someone comes back from the Claude approval step without success.

The redirect carried `access_denied`. For signing in with Claude, which is a Beta Service, that error covers two situations: the person declined the request, or the person can't approve it. A message about cancelling is wrong for the second group.

The booking site should explain that the sign-in didn't complete, without assuming that the person declined, and offer another way to log in. Wording such as "Signing in with Claude didn't complete. Choose another login option below." fits both cases, with the site's other login method placed next to it.